No single percentage tells a developer what reading from the prompt cache costs across Claude models. Paying 5% of base input applies to Claude Sonnet 5.5, Claude Sonnet 5.6, Claude Opus 5.5 and Claude Opus 5.6. The lower 2.5% rate covers Claude Fable 5.1, Claude Fable 5.2, Claude Mythos 5.1 and Claude Mythos 5.2. Models outside those two groups pay the default 10% for a prompt caching read.